A spreadsheet-formula assistant in Python crashes on rare requests with `ValueError`. Its developer put `try`/`except` around the line that reads the finished message, but the traceback points earlier, at the loop over events.

The assistant's tools use `eager_input_streaming: True`, which streams tool input from the Claude API as generated and without server validation. In the Python SDK, only tool-input JSON that cannot be parsed at all raises `ValueError`, and the stream iterator raises it. The guard has to wrap the stream, because wrapping only `get_final_message()` misses it.

```python
json_retries = 0
while True:
    try:
        with client.messages.stream(
            model="claude-opus-5-6", max_tokens=64000, tools=tools, messages=messages
        ) as stream:
            for event in stream:
                print(event.type)
            response = stream.get_final_message()
        break
    except ValueError:
        json_retries += 1
        if json_retries > 2:
            raise
```

The error arrives before the `tool_use` block completes, leaving no `tool_use_id` to answer, so the turn is re-issued a bounded number of times.